Beyond the basics taught to all staff, each team in a Claude Enterprise deployment can get training shaped by the work it really does. Team leads help pick out the high-value use cases, attendees receive prompt templates that are ready to use, and an executive sponsor shows that leadership backs the effort. Two to four weeks afterward, a follow-up handles questions raised by real use of Claude. Anthropic calls this format Department-Level Enablement.